Kwame, the founder of a small accounting software company, has a product announcement to get out. He needs a blog post, an email to subscribers and a press release, and his habit is to paste the same text into all three and trim it by hand.

The Marketing plugin for Claude includes a command for this: `/draft-content`. It drafts blog posts, social media, email newsletters, landing pages, press releases and case studies, with channel-specific formatting and SEO (search engine optimization) recommendations. That means each piece is formatted for its own channel.

Kwame adds the Marketing plugin and runs `/draft-content`. For the planning that comes before the writing, the same plugin offers `/campaign-plan`, which generates a full campaign brief. If an admin manages plugins for his organization, the plugin may not be available yet.